A SaaS vendor, a hardware distributor and a services firm run on completely different playbooks, so an employment law tool needs to know the business first. For that reason the employment-legal plugin's cold-start-interview skill, in Anthropic's claude-for-legal repository, treats "what does the company do" as the most important context and asks it at the start of Part 1, the 2-3 minute footprint stage. Users can answer in one sentence (what they sell, to whom, and whether by direct sales, channel, marketplace or subscription) or paste a link to a website, "about" page, Wikipedia article or latest 10-K.